The Ravio MCP, the integration connecting Claude to Ravio's compensation data and a user's own salary bands, has a set of tools for creating, extending and checking those bands. Ravio's Claude marketplace listing includes these six names:

```
create_band_group
create_band_location
create_bands_from_market
add_job_titles_to_band_group
add_geographical_location_to_band_location
get_band_issues
```

Three of them begin with `create`, two begin with `add`, and one begins with `get`.